Lena maintains an open-source charting library in her spare time. New issues pile up unsorted, and contributors wait days for a first look at their pull requests. Running Claude Code by hand on each one still depends on her finding a free evening.

To automate pull request reviews and issue triage with Claude Code, the best options are the GitHub Actions integration and the GitLab CI/CD integration. Both put Claude Code to work in CI, the automated pipeline attached to a repository, rather than in a session Lena drives herself. Her library lives on GitHub, so GitHub Actions is her choice; a project hosted on GitLab would use GitLab CI/CD for the same review and triage work. If she needed only automatic code review on every pull request, without issue triage, Claude Code also offers GitHub Code Review.